# Runbook: reading cma-dispatcher preflight failures and warnings

`cma-dispatcher` serves a CMA environment's work queue by giving sessions Kubernetes Agent Sandbox pods. Its preflight checks report on the cluster and the deployment. "Claim" and "direct" below refer to the two `-claim-mode` paths.

| Finding | What is required |
|---|---|
| Runtime class | `runtimeClassName` resolves to a RuntimeClass whose handler is `runsc`, `gvisor` or a Kata handler |
| Network policy management | the stored SandboxTemplate carries `networkPolicyManagement: Unmanaged` |
| Pod security | the namespace carries `pod-security.kubernetes.io/enforce: restricted` |
| Deployment shape | `replicas: 1`, strategy `Recreate` |
| API access | `work/stats` succeeds with the environment key |
| RBAC | SubjectAccessReviews allow the ServiceAccount each needed verb; creating TokenReviews is needed on claim and dropped on direct |

**Network enforcement fails on any cluster.** This version does not implement the check, so it fails unless `-skip-network-probe` downgrades it to a warning. The flag verifies nothing. An operator must confirm by hand that a sandbox pod can reach the dispatcher at the `-service-host` value and cannot reach other sandbox pods, the cluster's API server or `169.254.169.254`.

**Storage findings depend on the path.** On claim, the StorageClass of each volume claim template, or the cluster default, has to exist. On direct, when the template has no `workspace` volume and a workspace claim size is configured, the claim's StorageClass or the cluster default has to exist. `Retain` is a warning in both cases. On direct with neither a template `workspace` volume nor a claim size, a warning says that an emptyDir backs `/workspace` and a suspend discards it.